A platform engineer at an insurance broker records the outcome of each remote trigger operation performed by an agent on the Claude TypeScript Agent SDK. His code reads properties straight off the response body, and every property comes back `undefined`.

The `RemoteTrigger` tool returns the API response status and body for the trigger operation, and the body arrives as a string in the field `json`:

```typescript
type RemoteTriggerOutput = {
  status: number;
  json: string;
  summary?: string;
};

function record(out: RemoteTriggerOutput) {
  console.log(out.status, out.summary ?? "");
  return JSON.parse(out.json);
}
```

`status` is the API response status as a number, which he can log or branch on. `json` has to be parsed before its properties are readable. `summary` is an optional string, so his log line supplies a default when the output leaves it out.